**The lead-triage skill: purpose and inputs**

Anthropic's small-business plugin, published in the GitHub repository anthropics/knowledge-work-plugins, includes a skill named lead-triage (version 0.1.1). The skill scores inbound HubSpot leads by engagement signals, company fit and urgency markers, ranks the ones worth a call today, and attaches talking points. It also drafts follow-ups and proposes calendar times, but it instructs Claude never to send or book anything without the owner's approval.

A business owner reaches the skill by asking to prioritize, score or rank leads, by asking "who should I call first," or by asking about their pipeline. One neighboring request goes elsewhere. An owner who wants the ranked leads turned into a call list with time blocked on the calendar is routed to /call-list, which runs lead-triage first and then books the time.

The input is a filtered set of HubSpot contacts: those whose `lifecyclestage` is `Lead` or `MQL` and whose `hs_lead_status` is not `Unqualified`. The fields to fetch are listed in reference/hubspot-scoring.md. When HubSpot is not installed, not connected or returning errors, the skill tells Claude to keep going, to state the problem plainly, and to score a CSV export or a rough pasted list instead.

Each lead then receives a composite score built from four dimensions. Engagement counts email replies, opens and site visits recorded in HubSpot, and only the last 30 days qualify. Company fit and urgency form the second and third dimensions. The fourth is a recency penalty, which takes points away when the last activity happened less than 24 hours ago, because that lead has already been touched today.